**Q: When the clinical-trial-protocol skill writes the intervention sections, where does it get its material?**

Step 3 of the clinical-trial-protocol skill in Anthropic's anthropics/healthcare repository uses three inputs to write Sections 6-7. The intervention metadata supplies the intervention's type, name, classification and regulatory status. The clinical research summary from Step 1 contributes similar trials, dosing information and safety profiles. The existing protocol draft provides the study design, endpoints and schedule of activities.

Structure and regulatory requirements come from the protocol template selected in Step 2, and the content is adapted to the specific intervention and indication. Claude is also told to internalize two quality principles: comprehensive over brief, and specific over generic.